**Attaching a link rather than a file to an Asana task**

When the thing to attach to an Asana task is an external link, no file field is sent. The curl command instead uses `--form-string` for each value: `resource_subtype=external` together with `parent`, `url` and `name`. According to the asana-api skill's reference in Anthropic's claude-tag-plugins repository, these fields go to the same endpoint that handles file uploads, which is `POST /attachments`.